**Thinking tokens and the `max_tokens` budget**

Thinking tokens, which Claude Fable 5.2 spends on reasoning, are counted toward `max_tokens` in the Messages API. With a small limit, the response can hold a `thinking` block, no text at all, and this stop reason:

```text
stop_reason: "max_tokens"
```

Requests carried over from Claude Fable 5.1 are exposed if they fit their limit only because a prompt line discouraged thinking. Claude Fable 5.1 usually follows such a line, but it doesn't keep Claude Fable 5.2 from thinking at `medium` effort and above.